"Available integrations" is a table in the practice profile, the team document written by the cold-start interview of Anthropic's commercial-legal plugin. It lists four integrations, each with a ✓ or ✗ status and a fallback if unavailable:

- **CLM, meaning contract lifecycle management (Ironclad, Agiloft, etc.):** manual record-keeping, with the renewal-tracker skill running against a local register.
- **E-signature (DocuSign, etc.):** the user routes for signature outside the plugin.
- **Document storage (Drive / SharePoint / Box):** the user uploads agreements directly for each review.
- **Slack:** alerts and stakeholder summaries are delivered inline instead of posted.